**Our Rivet handlers are wired up, and I'm reviewing how we named the events and where the webhooks point. What does the Zoom plugin's guidance say to verify there?**

Two checks apply, both from the event and state handling step of the Rivet SDK preflight runbook in the partner-built Zoom plugin (Anthropic's `anthropics/knowledge-work-plugins` repository).

Event names must match exactly. The runbook's examples are `bot_notification` and `interactive_message_fields_editable`, and a handler in a `@zoom/rivet` app should use such names character for character.

Webhook endpoints are module-specific, and the runbook says to keep them aligned with the Marketplace subscription settings. Compare the endpoint each Rivet module exposes with what is configured in those settings.